Hundreds of documents needing review, a long list of sources to check against one another, or the same step applied to item after item: these jobs share a shape, with many pieces to get through. Within the multiagent feature of Claude Managed Agents, currently in beta, the matching tool is a dynamic workflow run, and the coordinator agent's `system` prompt should identify such tasks as ones that start a run.